**I set `CLAUDE_CODE_USE_MANTLE`. How can I tell whether Claude Code actually picked it up?**

Run `/status` inside Claude Code and look for this label:

```text
Amazon Bedrock (Mantle)
```

Mantle is an Amazon Bedrock endpoint with its own model lineup, separate from the standard Bedrock catalog, and `/status` should show that text once `CLAUDE_CODE_USE_MANTLE` is set. When the label is missing, the variable is not reaching the Claude Code process. In that case, confirm that the variable is exported in the same shell where you launched `claude`, or put it in the `env` block of your Claude Code settings file.